**Outline for an internal Managed Agents workshop?**

*I'm running a lunch session for coworkers. Half will use the Console quickstart and half the `/claude-api managed-agents-onboard` command. Do I need two agendas?*

One agenda covers both groups, because Claude Managed Agents onboarding has four beats and the Console quickstart follows the same sequence:

1. **Describe:** say what the agent should do and what starts it.
2. **Agent:** configure the tools, skills, model and system prompt.
3. **Environment:** define the sandbox, which other agents can reuse.
4. **Session:** set up a run and test it live.

Keep them in that order. Credentials are collected in the fourth beat, so your attendees aren't asked to authenticate while describing or configuring.